Does the choice between the Messages API and Managed Agents narrow which models can receive a system instruction after the conversation has begun? On Claude Platform on AWS it does not. Either API supports mid-conversation system messages with Claude Haiku 5.5, with Claude Sonnet 5.6 and 5.5, with Claude Opus 5.6, 5.5, 5 and 4.8, and with Claude Fable 5.2, 5.1 and 5. A developer can settle on one of these ten models first and pick the API afterward.